web-artifacts-builder, Anthropic's skill for building complex claude.ai HTML artifacts, states its technology stack in one line: "React 18 + TypeScript + Vite + Parcel (bundling) + Tailwind CSS + shadcn/ui". Six technologies are named, and React is the one listed with a version, 18. Parcel's role is marked in parentheses as bundling. The skill is published in the anthropics/skills repository on GitHub.